**Decision guide: which Zoom Contact Center web fix matches the symptom?**

The Zoom plugin for Claude, a partner-built plugin in Anthropic's knowledge-work-plugins repository, pairs common Contact Center web symptoms with a cause and a fix. The questions below follow that plugin's web troubleshooting guide.

**Does the widget fail to load?** Suspect blocked access. The guide's explanation is that script or network access is being stopped by the Content Security Policy (CSP) or by a domain allow-list. Revise the CSP headers and the Marketplace domain allow list entries.

**Is the app a progressive web app (PWA) that lacks its app context header?** The header in question is `x-zoom-app-context`, and the guide states that the PWA path does not supply it consistently. Use `getAppContext()` and a backend token decryption flow.

**Is engagement data being overwritten?** Examine how state is stored. The guide traces overwrites to state that is keyed globally when it should be keyed by `engagementId`. Persist state under each engagement's key and restore it from that same key.

**Are Smart Embed events failing to arrive?** Turn to the postMessage listener. Origin/type filtering that is absent or wrong is the cause the guide names. Implement strict message handling, and respond to the init and search events that are required.

| Symptom | Where to look |
|---|---|
| Widget does not load | CSP headers, Marketplace domain allow list |
| App context header missing in a PWA | `getAppContext()`, backend token decryption |
| Engagement data overwritten | State keys, `engagementId` |
| Smart Embed events not received | postMessage listener filtering |